The `PRICING` table in the Claude Cookbook's Python notebook "Cost Optimization on the Claude API" (August 9, 2026) holds dollars per million input and output tokens for four models. It is a hardcoded snapshot of list prices, and rates can change as new models ship or introductory pricing expires.

```python
FABLE = "claude-fable-5"
OPUS = "claude-opus-5"
SONNET = "claude-sonnet-5"
HAIKU = "claude-haiku-4-5"

PRICING = {
    FABLE: {"in": 10.00, "out": 50.00},
    OPUS: {"in": 5.00, "out": 25.00},
    SONNET: {"in": 2.00, "out": 10.00},
    HAIKU: {"in": 1.00, "out": 5.00},
}
```